**Owner wildcards in Claude Code marketplace policy**

An administrator can control where Claude Code users get plugins with two lists of marketplace sources. `strictKnownMarketplaces`, a managed setting, is an allowlist of the sources users may add and install from. `blockedMarketplaces` is the blocklist. When an organization keeps many marketplace repositories on GitHub, an owner wildcard covers them with one entry. It is a `github` entry whose `repo` value has the form `"<owner>/*"`, and it matches every repository under that owner.

The feature has two limits on availability. It requires Claude Code v2.1.223 or later, and it works only in `strictKnownMarketplaces` and `blockedMarketplaces`.

This `managed-settings.json` allows any marketplace repository in the `acme-corp` organization:

```json
{
  "strictKnownMarketplaces": [
    { "source": "github", "repo": "acme-corp/*" }
  ]
}
```

The asterisk has to fill the entire repository-name position. Values such as `*`, `*/plugins` and `acme-corp/tools-*` are invalid. Claude Code ignores them, and they match no repository at all.

A wildcard matches more narrowly in the allowlist than in the blocklist. In `strictKnownMarketplaces`, it recognizes only sources written as `owner/repo`, so a git URL that clones the very same repository is not a match. The owner comparison there is case-sensitive. In `blockedMarketplaces`, the wildcard catches any spelling of the source, including git URLs that resolve to the same github.com repository, and it disregards case when comparing the owner.